**Kodif and the Idea of Support as an Asset**

Kodif is a customer support automation platform founded by a former Uber engineering leader. It runs AI agents on Claude in Amazon Bedrock, and those agents automate up to 90% of support tickets. The company's stated aim goes beyond handling volume: it wants to turn support departments, usually treated as cost centers, into sources of revenue and business intelligence.

The idea grew out of the founders' earlier work. They had built Uber's customer service automation platform, which saved Uber an estimated $5-6 billion annually, and they saw a chance to use AI to move support from a necessary expense to a strategic asset. Chyngyz Dzhumanazarov, Kodif's co-founder and CEO, described the habit they wanted to break: "Most companies consider customer support a necessary evil and try to solve challenges by throwing more people at the problem rather than investing in technology."

Treating support as an asset depends on a particular view of tickets. Dzhumanazarov calls customer service data "a mirror reflecting the state of your whole business," and he argues that support can be a source of insights and revenue instead of only a cost.

Kodif applies that view by having Claude convert unstructured support data into business intelligence. Claude analyzes the content of tickets, identifies trends, groups similar issues into buckets, and surfaces emerging problems. Support leaders can then understand patterns in real time and pass what they learn to other departments. In Anthropic's case study of Kodif, tickets are described as a window into operational, product, and business challenges that need attention.